**Why index calls name no model in the Claude sub-question recipe**

Calls such as `VectorStoreIndex.from_documents(lyft_docs[:100])` and `lyft_index.as_query_engine(similarity_top_k=5)` carry no LLM or embedding argument in the Claude Cookbook's Python recipe SubQuestionQueryEngine (March 1, 2024). The models are chosen once, near the top of the notebook, together with a chunk size of 512. With `llm` holding Claude Opus 5.5 and `embed_model` holding the `BAAI/bge-base-en-v1.5` embedding model, those choices are recorded on LlamaIndex's `Settings` object.

```python
from llama_index.core import Settings
Settings.llm = llm
Settings.embed_model = embed_model
Settings.chunk_size = 512
```